**Sending one specific job to the reviewer**

Before merging his login changes, Kwame wants his review helper to look at them. Writing "maybe have the reviewer check this" leaves the decision open, and for this one job he wants to give an instruction.

An @-mention in Claude Code does that: it tells Claude to run a chosen subagent for one task. A subagent is a specialized assistant that works in its own context window. Kwame types `@` and picks the subagent from the typeahead, the list of suggestions that appears as he types, just as he would @-mention a file:

```text
@"code-reviewer (agent)" look at the auth changes
```

The mention doesn't pass his words straight to the subagent. His full message still goes to Claude, and Claude writes the subagent's task prompt based on what Kwame asked for.